**Briefing for product managers: questions that draw a follow-up**

The Product Counsel plugin (product-legal) in Anthropic's anthropics/claude-for-legal repository has a skill called `is-this-a-problem` for the short legal questions that product managers send over Slack. Phrases such as "sanity check", "can we do X", "quick question", "do I need legal review for" and "is this a problem" are its cues, and it answers by matching the question against the legal team's risk calibration table.

The skill aims for speed, on the reasoning that the asker wants an answer, not a memo. It assumes most such messages are either harmless, a real issue to be routed, or something that looks fine while hiding a trap. The last group explains why a reply may start with a follow-up. Its trap table includes these everyday cases:

- **A/B testing the pricing page.** Differential pricing by segment can implicate consumer-protection and anti-discrimination regimes. Expect to say whether both arms see the same price for the same thing and how users are assigned.
- **Auto-enrolling users in a new feature.** Default-on behavior for people who previously opted out can implicate consent and consumer-protection rules: "Does this respect existing preferences?"
- **Customer logos on the site.** Permission to use a logo is separate from the contract relationship and may involve publicity or endorsement rules and the customer's contract terms. The catch is what the contract says about publicity and whether written permission exists.
- **Adding a vendor to an integration.** The vendor may touch a new data category: "What data flows to them?"
- **"It's just an internal tool."** Internal tools still process personal data, so whose data it touches matters.
- **"We already do something similar."** The issue usually lies in the difference: "Similar how? What's actually different?"